**A report keeps building while a payment call is held**

Take a script that requests a payment needing your confirmation and also gathers figures for a report. The line that uses the payment's result has to wait for you. The figure-gathering calls don't depend on that result, so they can go ahead, as can the agent and any other script, though the server may delay a call. Claude Managed Agents (beta) behaves this way with async tools: an approval holds one call.